At a small HVAC service company, the office manager thinks about reordering only when a technician reports that the filter shelf is empty. Every order turns into a rush. She uses Anthropic's small-business plugin and has Google Calendar connected, which brings one part of the inventory-planner skill into play.

When Google Calendar is connected, the skill tells Claude to offer a recurring calendar block for the restock decision. The skill's stated view is that this "works far better as a rhythm than as a fire drill." The offer belongs to the step in which Claude drafts purchase orders and vendor emails for approval. It depends on the calendar connection, and it is an offer that the office manager can take or decline. If she accepts, deciding what to reorder gets a repeating slot on her calendar.